Darnell supports two teams whose Claude Code is administered from the Enterprise Admin Console. In one organization, developers sign in to a gateway through the company's identity provider. In the other, Claude Code itself signs developers in to the cloud provider. Tickets keep arriving that ask, "Did my second login go through?"

He can answer from the developer's own terminal: start `claude` and run `/status`. Where developers sign in through the organization's identity provider, the **Gateway sign-in** row shows the developer's sign-in name and the identity provider's host. Where Claude Code signs developers in to the cloud provider, he reads the **Google Cloud sign-in** row or the **Microsoft Foundry sign-in** row, depending on the provider, and it should show `signed in`. Each row applies only to its own kind of sign-in.